**`isLocalDevMcpEnabled`**

Setting `isLocalDevMcpEnabled` to `false` turns off users' local MCP (Model Context Protocol) servers in Claude Desktop on 3P. It is relevant on macOS when a corporate launcher starts Claude Code inside the organization's own sandbox, since Claude Desktop runs these servers itself, outside both launcher and sandbox. The value has a wider effect as well: local servers inside the sandbox stop too.